**Q: I'm new to this, so bear with me. If I add the NetSuite AI Companion plug-in to Claude, that's all I need for it to pull my NetSuite data, right?**

No, the plug-in alone is not enough. NetSuite AI Companion requires the NetSuite AI Connector Service in order to access NetSuite data, so that service has to be in place as well. What the plug-in itself includes is a skill named `netsuite-ai-connector-instructions`. It helps to keep the two pieces separate in your mind: the skill ships inside the Claude-compatible plug-in, whose purpose is to guide AI assistants that use NetSuite AI Connector, while the NetSuite AI Connector Service is the dependency that reaching NetSuite data calls for.